With the proxy image pushed, the operator of a sports-statistics feed needs the certificate and shared key that the proxy depends on.

On Kubernetes, the egress gateway of self-hosted Claude Managed Agents needs a certificate authority and a random gateway key. With OpenSSL 3.0 or later, run:

```bash
(umask 077 && openssl req -x509 -newkey ec -pkeyopt ec_paramgen_curve:P-384 -pkeyopt ec_param_enc:named_curve -nodes -days 825 \
  -subj "/CN=cma-server egress gateway" \
  -addext "basicConstraints=critical,CA:TRUE,pathlen:0" \
  -addext "keyUsage=critical,keyCertSign,cRLSign" \
  -addext "subjectKeyIdentifier=hash" \
  -keyout egress-ca.key -out egress-ca.crt)
kubectl -n cma create secret tls cma-egress-ca --cert=egress-ca.crt --key=egress-ca.key
kubectl -n cma-server create configmap cma-egress-ca --from-file=ca.crt=egress-ca.crt
GATEWAY_KEY=$(openssl rand -hex 32)
printf %s "$GATEWAY_KEY" | kubectl -n cma create secret generic cma-egress-gateway-key --from-file=gateway-key=/dev/stdin
printf %s "$GATEWAY_KEY" | kubectl -n cma-server create secret generic cma-egress-gateway-key --from-file=gateway-key=/dev/stdin
unset GATEWAY_KEY
```

The P-384 certificate lasts 825 days. It is stored as the TLS secret `cma-egress-ca` in `cma` and as a configmap of that name in `cma-server`. The same gateway key goes into `cma-egress-gateway-key` in both namespaces. Afterward, delete `egress-ca.key`, because anyone who holds that private key can impersonate any website to your sandboxes.